Before moving five internal agents to Claude Mythos 5.2, Sofia wants to know which ones could break. She searches each codebase for places that touch conversation history.

The thing to look for is any rewriting of earlier turns mid-conversation. Under preserved thinking, which applies to all API accounts on Claude Mythos 5.2, the Messages API returns an error when the context before a thinking block (an encrypted reasoning record) has been modified. Three patterns in particular may need adjustment:

- Context compaction done by the client.
- Injected system reminders.
- Changing tools mid-session.

Compaction (beta) replaces client-side compaction, and mid-conversation tool changes (beta) add or remove tools without editing earlier turns. The preserved thinking documentation explains how to check an integration and make common edits. Colleagues who use Claude Code, Claude Cowork, or Claude.ai have nothing to change, because those products handle thinking blocks themselves.